Staging logs for a pet-supply store's help agent fill with 400 errors the moment the config names Claude Opus 5. The developer wants the cause, plus anything else in the project that the older model left behind.

Running `/claude-api prompt-audit` in Claude Code checks prompts and request code together. Anthropic's support-desk example shows what it can surface. Of 10 findings, three mattered most:

1. `budget_tokens` returns a 400 on Claude Opus 5, so the code could not run against its own target model.
2. The prompt contradicted itself: one line required confirmation before every refund, while another said to process every eligible refund immediately.
3. A `<scratchpad>` reasoning scaffold and a mandatory 6-step procedure fought the model and forced four tool calls on a "where's my package" ticket.

The pet-supply developer should look for `budget_tokens` first, since the audit ranked it as an outage and the others as quality problems.